**Q: I've written wrappers for 14 Claude Enterprise Plugins API endpoints and think I'm done. What's the full count, so I can check coverage?**

You're four short: the Plugins API exposes 18 endpoints, spread over five resources. Tick yours off against this breakdown:

- **Plugins, five:** list, upload, look up, choose the served version, delete.
- **Plugin versions, four:** list history, upload, look up, download files.
- **Installation settings, three:** read, set, remove.
- **Shares, one:** read who a member shared their own plugin with.
- **Plugin marketplaces, five:** list to find an ID, look up, set the default installation setting, validate a repository, validate an archive.

The first four resources live under `/v1/organizations/plugins`, and marketplaces live under `/v1/organizations/plugin_marketplaces`.